Plugin files in a member's personal marketplace can be downloaded through the Claude Enterprise Plugins API, even files that are not visible in claude.ai's admin settings. These downloads may appear in the Compliance API Activity Feed, though there is no guarantee that an entry is made. Any one of three read scopes is enough for the download: `read:plugins`, `read:org_audit`, or `read:compliance_org_data` (the last while the Compliance API is on).